**Q: So `ip-clause-review` just walks through each IP clause in order and grades it on its own?**

No, the skill in the ip-legal plugin of anthropics/claude-for-legal asks for more than that. When the agreement is an employment, consulting, SOW (statement of work) or work-for-hire document, Claude is told to run the assignment gap check first, ahead of the other findings. The skill also directs Claude to check cross-clause consistency, "not just clause-by-clause." Finally, it calls for notes on jurisdiction implications, naming moral rights, work-for-hire, implied license and patent indemnity.